Guests at a ski resort ask the concierge app things like "Which lifts are open, and can I still book a lesson?" Answering takes several lookups in a row. The C# developer would rather not write the code that runs each lookup Claude asks for, sends back the result and repeats.

Letting Claude call an application's functions is tool use, and in the Anthropic C# SDK tool use goes through the Messages API. The repeated cycle of running tools and returning their results is the tool execution loop. The SDK can run that loop automatically with `BetaToolRunner`.

The class is found with the beta helper utilities rather than with the message types:

```csharp
using Anthropic.Helpers.Beta; // BetaToolRunner
```

`BetaToolRunner` is a beta helper, which the resort's team should take into account before relying on it.